Sending a set of saved conversations through in bulk looks like a quick way to validate a Claude Sonnet 5.6 migration, but it can conceal edited history. A regular Messages API request whose content changed ahead of a replayed thinking block fails by default with the "bound to a different conversation" 400 error. A batch item with the identical flaw reports no error under the defaults, and its failing thinking blocks may be dropped. Run the prefix-check test on Sonnet 5.6 itself and keep it out of a batch.